One morning Elena, a novelist on the Pro plan, opens Claude and finds that the two mode options have gone from her message box. She worries about the project holding her manuscript notes and looks for a switch to restore the old layout.

Her account has moved to the unified Claude experience, in which chat and Claude Cowork share a single conversation. On Pro, Max, and Ultra plans there are no settings to enable for it. Elena's chats, tasks, projects, and settings come with her when the account moves, so the manuscript project came along too.

The move is one-way on these plans: once an account is in the unified experience, it can't switch back to separate **Chat** and **Cowork** options. Elena now describes what she needs in the message box, whether it is a quick question or multi-step work.